Halfway through building a searchable archive for a local history society, a volunteer programmer named Kenji has three separate questions. He is unsure whether his setup is complete, he wants to see every operation available to him, and he needs documentation for writing his own script.

The GoodMem plugin for Claude, which provides memory infrastructure for AI agents, has one slash command for each question:

```
/goodmem:help
/goodmem:mcp
/goodmem:python
```

`/goodmem:help` gives setup guidance. `/goodmem:mcp` shows the full MCP tools reference; the plugin exposes 41 such tools across 10 functional namespaces, and Claude invokes them for natural-language requests. `/goodmem:python` provides the Python SDK documentation, which covers the library used in scripts for RAG pipelines and retrieval applications. Kenji would use the first while getting configured, the second to browse the tools, and the third when turning to code.